The Claude Tag usage page (`claude.ai/admin-settings/usage/claude-tag`), where the monthly spend limit is set, isn't shown to every organization. Three cases are redirected to personal usage settings instead: a trial organization that hasn't enabled usage billing, a single-seat Team plan, and an admin whose role can't view billing. An organization with a hybrid desktop deployment is redirected to personal settings.